**When `user.message` is refused because of a budget**

`user.message` starts new work in a Claude Managed Agents (beta) session, so it is rejected while the session is at or over its budget, the hard dollar cap on its spend. The response is a 400 error naming the settle events, those that resolve work already in progress, which the session still accepts:

- `user.tool_confirmation`
- `user.tool_result`
- `user.custom_tool_result`
- `user.interrupt`

Any other event that would start new work is treated the same way. Changing or removing the budget resumes the work it paused.